A second `user.define_outcome` event is the way to chain outcomes in a Claude Managed Agents (beta) session. An outcome is an end result graded against a rubric, and a session supports only one at a time. The client therefore waits for the previous outcome's terminal `span.outcome_evaluation_end` event before sending the next definition. Starting another outcome is one option after the final evaluation; continuing as a conversational session is the other. The session retains the history of the prior outcome.